**Decision guide: finding the lesson to differentiate in science**

In the GitHub repository anthropics/k12-teacher-skills, the `k12-lesson-differentiation` skill adapts an existing lesson into below, at and above proficiency-level versions. When the subject is science, it loads `plugin/skills/k12-lesson-differentiation/references/science.md`, a pedagogy reference with eight differentiation rules for Claude to apply to every differentiated lesson. Before those rules come into play, Claude must work out which lesson it is adapting.

**Was a lesson produced or discussed earlier in the conversation?** This is Scenario A. Claude is told to use that lesson directly and not ask the teacher to share it again.

**Did the teacher upload a file (Scenario B) or link a URL (Scenario B2)?** Claude reads the file or fetches the URL first. It then confirms the grade level, the Performance Expectation (PE), the anchoring phenomenon, the lesson structure and phases, and the foregrounded SEP(s) and CCC(s), meaning the practices and crosscutting concepts the lesson emphasizes. When a file is unreadable or a fetch fails, Claude surfaces the error clearly and asks the teacher to re-share, paste or upload the lesson. Silently fabricating a lesson is forbidden.

**Is there no lesson at all?** In Scenario C, Claude asks before proceeding: "Happy to differentiate. Do you have a specific lesson in mind? You can paste it, share a file, or tell me the grade + topic + standard and I'll work from that."

**Is the class using OpenSciEd (OSE)?** Use is confirmed if the teacher says so explicitly, or if the uploaded lesson has OSE structural markers: Driving Question Board (DQB) references, Scientists Circle or consensus model activities, or "What are we figuring out?" framing in the objective. An explicit statement from the teacher outranks signals in the lesson, including curriculum branding.